**825 days of validity, then a fresh certificate authority**

The egress gateway certificate in a Kubernetes deployment of self-hosted Claude Managed Agents lasts 825 days. Renewal means picking a time when no session runs and generating everything anew, which is why the `egress-ca.key` file deleted at install isn't needed. Rerun the entire step "Create the certificate authority and the gateway key", extending all four lines that run `kubectl create`, as in this example:

```bash
printf %s "$GATEWAY_KEY" | kubectl -n cma create secret generic cma-egress-gateway-key --from-file=gateway-key=/dev/stdin --dry-run=client -o yaml | kubectl apply -f -
```

A restart of the servers and gateway follows.